**`MessageParam` union and the request JSON (Claude API, Go v2 and Java v3)**

`MessageParam` was split into a user, an assistant, and a system type in the Go SDK v2 and the Java SDK v3, and `BetaMessageParam` was split likewise. The split changes how code builds and reads messages, while the JSON that the SDK sends for them stays the same. One exception exists in both languages: the keys of a beta system message come in a different order. In Java v3, `role` is written ahead of `content` in such a message.